**Fee-shifting and governing law in the commercial-legal NDA triage: where do the standards come from?**

Both come from the team's playbook in `~/.claude/plugins/config/claude-for-legal/commercial-legal/CLAUDE.md`. For attorneys' fees, the nda-review skill in Anthropic's claude-for-legal repository has Claude check for fee-shifting provisions and determine whether they are mutual, one-sided, or prevailing-party, then apply the team's position from that file. For governing law, the skill points to a specific entry: `Governing law and venue`, under the `## Playbook` heading in the same CLAUDE.md. The skill itself lists the categories to check and doesn't name an acceptable fee arrangement or jurisdiction.